The copyright guardrail in Anthropic's `k12-lesson-plan-creation` skill tells Claude to always write original content. Curriculum materials from the Learning Commons Knowledge Graph, the standards connector the skill can use, may inform only six things: structure, scope, text selection, phenomenon selection, problem context and lesson-arc design. Claude must never reproduce verbatim from those materials any student-facing text, teacher notes, comprehension questions, investigation prompts, discussion questions, activity narratives or problem contexts.